# A setup conversation: a nearby-places widget on the Lock Screen

Dana had Claude for iOS make a widget that uses her location. Custom widgets like this are in beta on the Pro, Max, and Ultra plans. She asks Lee for help placing it.

**Dana:** I tried the Add Widget list, and Claude isn't there.

**Lee:** Does your Claude app require Face ID or Touch ID? iOS hides the widgets of those apps. Touch and hold the Claude icon and tap "Don't Require Face ID." If Claude appears without Widgets, update the app and install iOS 26.4 or later, or iPadOS 26.4 or later on an iPad. Seeing "This widget isn't available for this account" would mean your plan doesn't include widgets.

**Dana:** It's there now. How do I get it on the Lock Screen?

**Lee:** Touch and hold the Lock Screen, tap "Customize," and tap above or below the clock. Choose "Claude," add "Widgets," then tap it to pick yours. Some widgets have no Lock Screen version, and you can ask Claude to add one.

**Dana:** Earlier, iOS asked about location on my water tracker, which doesn't use it.

**Lee:** It asks once for Claude widgets, so the request can land on one like that.

**Dana:** How exact is the location?

**Lee:** It's rounded to about one kilometer unless you turn on Exact location on the widget's page. Either way, the widget can send it to Claude and the sites you allowed, even with the app closed.

**Dana:** And while I'm walking?

**Lee:** Turn on Update when you move. iOS asks to always allow location, which gives the widget background access. That applies to this widget alone, or to all your location widgets in app versions before 1.261218. You can change it in iOS Settings at any time.